Thirty seconds is the pause Claude takes before retrying after PayPal's `list_transactions` call returns a 429 rate-limit error. Should the retry also be blocked, the user gets a choice in these words: "PayPal is temporarily rate-limited. Would you like to switch to QuickBooks/Square, or continue with partial data?" The wait, the retry and the fallback offer are instructions from the content-strategy skill, part of Anthropic's Small Business plugin, and they keep the analysis from crashing.